**No AWS secret values in the session's environment**

Lin, a backend developer, is debugging a Code session and lists its environment variables, expecting to find AWS secret values. She finds `AWS_SHARED_CREDENTIALS_FILE` and `AWS_PROFILE` instead and suspects that something is broken.

This is how in-app AWS sign-in works in Claude Desktop on 3P (third-party) with Amazon Bedrock. When Lin signed in, the app stored her IAM Identity Center token. At the start of each task or Code session, it exchanges that token with Identity Center for short-lived AWS credentials, scoped to the AWS account and permission set that her administrator configured.

The app writes those credentials to the session's AWS credentials files. The session reads them through `AWS_SHARED_CREDENTIALS_FILE` and `AWS_PROFILE`, so the secret values are never passed as environment variables.